**I'm defining a type for agent references in our Claude Managed Agents wrapper. Do sessions and deployments need separate types?**

One type covers both. The required `agent` field takes identical shapes on CreateSession and CreateDeployment in the Managed Agents beta, and there are three:

- A plain string ID such as `"agent_abc123"`, which is shorthand for the agent's latest version.
- `{type: "agent", id, version}`, which selects a specific version.
- `{type: "agent_with_overrides", id, version?, ...}`, which applies session-local overrides of `model`, `system`, `tools`, `mcp_servers` or `skills`.

A versioned reference looks like this:

```json
{ "type": "agent", "id": "agent_def456", "version": 4 }
```

In the overrides form, `version` is optional.